Every morning Lena changes into a project directory in her shell, then opens the Claude Desktop app and clicks through folders to find that same directory. She tried starting a Claude Code terminal session only to send it across, but that adds a step she doesn't want.

The Claude Code CLI has a flag that skips both detours. From the project directory she runs:

```bash
claude --desktop
```

Claude Desktop opens on the current directory, and no terminal session starts. The `--desktop` flag requires Claude Code v2.1.285 or later. It also has the same requirements as the `/desktop` command, which moves a CLI session into the app. That means macOS, Windows, or Linux outside WSL, later versions for ARM64 Windows, Linux, and Console or API key sign-ins, and no availability on a third-party provider or in a Claude apps gateway session.